**`"sdk_host_builtin_mcp"` and session ownership**

`"sdk_host_builtin_mcp"` is a `tool_source` value on Claude Code's OpenTelemetry event `claude_code.tool_decision`. It marks a server that Claude Desktop provides in-process, and it applies only in a session that Claude Desktop owns. Ownership requires two things: Claude Desktop started the session from `claude-desktop`, `claude-desktop-3p` or `local-agent`, its own entrypoints, and the session isn't a nested child. In nested sessions, including those that Claude Code itself spawns, these servers are reported as `"mcp"`.